**Choosing Brave, Tavily, Exa or a custom search endpoint**

An administrator who turns on device-side web search in Claude Desktop on 3P has to say which search provider answers the queries. There are four options: Brave, Tavily, Exa or a custom endpoint. The choice is written as `brave`, `tavily`, `exa` or `custom` in the `provider` field of the `managedMcpServers` entry that has `server` set to `websearch`. That field is mandatory for such an entry.

```json
{ "name": "search", "server": "websearch", "provider": "exa" }
```